**The `settings` key in a Claude apps gateway `managed` policy**

`settings` is the name that earlier releases used for the `cli` key, the block that holds a policy's Claude Code settings in `gateway.yaml`. The Claude apps gateway still accepts `settings` as an alias for `cli`. New deployments should use the `code` key, which requires Claude Code v2.1.296 or later on the gateway server. A file containing `code` together with `cli` or `settings` stops the gateway at boot.